Anneke owns a small furniture delivery business and has listed nine absolute requirements for a new driver. Almost nobody who applied meets all nine, and she suspects the list is the problem.

The hiring-screener skill in Anthropic's Small Business plugin addresses this in its rubric reference. Must-haves are the items whose absence disqualifies a candidate, and the reference says to keep that list short and honest, at three or four items. Its examples are the license the work legally requires, a clean driving record for a driving role, and availability for the actual shift. The reasoning is that a must-have that is really a nice-to-have shrinks the field for no reason and disproportionately screens out good candidates from non-traditional paths. Anneke can keep the driving record and shift availability as must-haves and move the items that are really preferences into a tier that doesn't disqualify.